**Design note: customer attribution when every request shares one EFS user profile**

*Background.* Our invoicing assistant runs on Claude Platform with Enterprise Frontier Safeguards (EFS). We answered No to the question about our end users, and we hold the key and bucket ourselves. With both conditions met, one user profile covers the whole application, and we skip the eligibility check and the eligibility mark.

*Constraint.* The profile is to be used only with that key and bucket. Code that works with any other key or bucket must not send this profile's ID.

*Request shape.* Every request goes through the workspace that has EFS turned on and carries the approved profile's ID in one header:

```http
anthropic-user-profile-id: <approved user profile ID>
```

The value is the same for all traffic, so it belongs in application configuration and not in the customer record.

*Problem.* A request made for a bakery and a request made for a law office carry the same ID. The user profile doesn't tell our customers apart, so it can't answer the question of whose request produced a given message.

*Decision.* For each response, we log the ID that we use for the customer together with the message ID. The Python helper below is our own code and calls no SDK:

```python
import logging

log = logging.getLogger("attribution")

def record(customer_id: str, message_id: str) -> None:
    log.info("customer=%s message=%s", customer_id, message_id)
```

The component that sends requests calls `record` once per message, which gives us a row linking each message ID to a customer.